**Comparison: Two Views of the Same Change at EvenUp and at a Customer Firm**

Anthropic's case study on EvenUp, which builds a Claude-based AI platform for personal injury law firms, reports on the shift in daily work from two positions. One is inside EvenUp, and the other is inside a law firm that uses its product.

| | Inside EvenUp | Inside an Ohio personal injury firm |
|---|---|---|
| Speaker | Emre Yamangil, Principal Machine Learning Engineer | A paralegal |
| Tools | Claude Enterprise, used by more than 200 employees, and Claude Code, which was spreading through engineering | EvenUp's platform |
| Starting point | Internal projects that would not have been staffed | Over 25 years of medical billing spreadsheets |
| Reported result | New internal tools built with Claude | Faster cases and less stress |

**The engineer's view.** Yamangil's team used Claude to create a group of agents tasked with debugging the company's other agents, along with an AI cost-and-forecasting system. Speaking of the pair, he said: "Neither project would have ever been staffed on its own. Both exist now."

**The paralegal's view.** The paralegal described reluctance that gave way under the pressure of growth: "At first, I was hesitant to give up control, but with the way our firm is growing, I just don't have the time I used to." The same speaker called EvenUp "a huge stress relief" and said that it helps the firm move cases faster, benefits the client and supports the whole firm.